One network path described for Claude Code self-hosted environments carries no traffic: a WebSocket tunnel to `api.anthropic.com` that never opens, since the component it belongs to isn't available. That component is the SCM connector, an optional piece of the orchestrator that starts runners. Anyone mapping outbound connections for this public beta (Team and Enterprise plans, off by default) shouldn't confuse the tunnel with the WebSocket that a session's child process opens for Anthropic-managed git.